**When a Claude Science user picks a use case per chat**

Some Claude Science users in Claude select an approved use case for each chat, while others have no choice to make. The number of use cases their admin assigned decides it. One use case simply applies in Claude chats, and two or more call for a per-chat choice, with High-risk use cases counted in the total. These use cases come from the Life Sciences Verification Program (LSVP), and https://support.claude.com/en/articles/16975617 explains how to choose one.